Once a hundred people have seen a wrong price in a public post, the business owner has no quiet way to correct it. For that reason Claude is told to state a price only when the Shopify connector returned it, and to carry the figure from the API response exactly, without rounding it, converting it or inferring a sale price. Anthropic's social-content-engine skill, in the small-business plugin, ranks a wrong public price as the costliest mistake it can make.